**Q: I assumed a tool reference in the Claude Messages API accepts any string as the name, so something dotted like `orders.lookup` should work. Correct?**

It won't match the allowed pattern. A `ToolReferenceBlock` has two fields: `type`, which is `"tool_reference"`, and `tool_name`, a string of 1 to 256 characters. The name must match `^[a-zA-Z0-9_-]{1,256}$`, which permits only letters, digits, underscores and hyphens. A dot, a space or a slash falls outside that set, and an empty string is too short.

Replacing the dot with an underscore produces a name that fits:

```json
{
  "type": "tool_reference",
  "tool_name": "orders_lookup"
}
```

A hyphenated form such as `orders-lookup` also satisfies the pattern.